**Claude in Chrome with `ANTHROPIC_BASE_URL` set**

Claude in Chrome can be governed by an organization's own Claude in Chrome policy. Claude Code 2.1.359 (January 5, 2027) changed Claude in Chrome to follow that policy when `ANTHROPIC_BASE_URL` is set. From that version, having the variable set does not place Claude in Chrome outside the organization's policy.